To launch a local (`stdio`) MCP server differently on each operating system, Claude Desktop on 3P allows five settings to be restated: `command`, `args`, `env`, `envHelper` and `envHelperArgs`. For a remote server or a web search entry, the two that can vary are `headersHelper` and `headersHelperArgs`, and a system-specific `headersHelper` should appear only when the main entry has one too. These restated values sit in the `managedMcpServers` entry under `platformOverrides`.